**What does an in-progress update for an async tool call look like on the Claude API?**

It is a `tool_result` block with `"status": "running"`, sent as a late result, meaning a result that your application delivers for a call that has already started:

```json
{
  "type": "tool_result",
  "tool_use_id": "toolu_01",
  "content": "Job 12: 120 of 228 tests done so far. FAILED test_login",
  "status": "running"
}
```

Two rules apply to `content`. It should state that the work hasn't finished, which "so far" does here. It should also hold only output that you haven't sent before. The job ID is the one thing to repeat in each update. If Claude has already seen the `test_login` failure, leave it out of the next block.